Voice mode is a beta feature of the Claude apps that lets a person hold a complete spoken conversation with Claude. The person says a prompt aloud and hears Claude's reply spoken back, with no need to type the question or read a written answer. This makes Claude easier to use when someone's hands are busy but their mind is free. Voice mode is offered on all plans in Claude Mobile (iOS and Android), Claude Desktop, and the web.